A pending server tool call is a `server_tool_use` block in a Claude API response that has no result block yet. Two stop reasons can leave one behind: `pause_turn`, when the server-side loop pauses, and `tool_use`, when Claude also called a client tool that your code must run first. The timing is identical for both. The API executes the pending server tool at the start of your next request, which should define the same tools.